**Questions and answers on using the initiating-coverage skill**

These questions concern initiating-coverage, the five-task skill for equity research initiation reports in Anthropic's financial-services repository.

**I built the financial model yesterday. Is it available to the valuation task today?**
Not automatically, if today's work is in a new session. Outputs carry forward on their own only within the same session. Across sessions the skill asks you to reference earlier outputs explicitly, as in "Use Task 3 with the model from yesterday at [path]". The same applies to report assembly, where its example is "Use Task 5 with the research document at [path]".

**What does the skill script for a Task 5 request with nothing else done?**
Its example dialogue covers this case, using Tesla as the company. Claude checks Task 1 (company research), Task 2 (financial model), Task 3 (valuation) and Task 4 (charts), and marks each one "NOT FOUND". It declares "VERIFICATION FAILED", explains that Task 5 requires all previous tasks to be complete, and lists the four in order with a return to Task 5 as the fifth step. The reply ends by asking whether the user wants to start with Task 1.

**Where is the deeper material on valuation methods?**
Task 3 has a supplementary file, `references/valuation-methodologies.md`, which goes in depth on DCF (discounted cash flow) and comps (comparable companies).

**Does report assembly have supporting files?**
It has two. The report's structure is in `assets/report-template.md`, and the quality checks are in `assets/quality-checklist.md`. Tasks 3 and 5 are the only ones for which the skill lists supplementary files.